# Release history: control and safeguards in the Claude Agent SDK for TypeScript, 0.3.219 to 0.3.224

Across three releases, the Claude Agent SDK for TypeScript gave host applications tighter control over interrupts, resumes, sandboxed commands and cost reporting.

Version 0.3.219 extended the interrupt control request with `cancel_queued`. A host that opted in cancelled queued and pending-dispatch messages along with the abort, and the capability name was `interrupt_cancel_queued_v1`. Two entries also joined the SDK settings types. `sandbox.network.strictAllowlist` deterministically denied non-allowlisted hosts in sandboxed commands, and `workflowSizeGuideline` set the advisory size guideline for dynamic workflows.

Version 0.3.223 addressed resumes that truncate a session. The new `resumeDropsTurn` option worked with `resumeSessionAt`: the caller declared the turn it intended to drop, and the CLI refused the resume if anything else would be discarded. That release also documented the difference between two fields on stream-json results. `usage` was described as per-turn and limited to the main loop. `modelUsage` was described as cumulative, covering all query-pipeline calls, and was named the field for cost accounting.

Version 0.3.224 returned to the sandbox and added credential-masking fields to `Settings`. They came in three groups. The first was `decode: 'jwt'` with `maskClaims`. The second was `extract` and `onExtractNoMatch`, both on `envVars`. The third was `awsPairs` and `sigv4`, which served AWS SigV4 re-signing.